**Q: We never switched on the Claude Chrome extension for our company. Do I have to enable it before people can use it?**

Probably not. Claude in Chrome, the extension that lets Claude work in the page a user already has open in Chrome, is on by default for organizations on Team plans. On Enterprise plans it also turns on by default, unless your organization has already disabled it.

HIPAA is the exception. If your organization has enabled HIPAA, Claude in Chrome stays off until an Owner or Primary Owner turns it on in **Organization settings**. Being allowed at the organization level doesn't put the extension on anyone's computer, so it still has to be deployed or installed.